Rebuilding the server image just to bake in one small file seemed the only option to a developer of a theater-lighting rental system. Her self-hosted Claude Managed Agents server, installed with the server Helm chart, has to read a HashiCorp Vault AppRole secret ID from disk.

The chart can supply the file. It mounts each key of the Secret named in `server.extensionFiles.secretName` as a file under `/run/cma-server/extension-files/`.

1. Create a Secret in the server's namespace, with the secret ID under a key such as `secret-id`.
2. Set the chart's `server.extensionFiles.secretName` to that Secret's name.
3. Point `approle.secret_id_file` in the server's settings at the mounted path:

```yaml
secret_store:
  type: hashicorp_vault
  address: https://vault.internal:8200
  prefix: cma-server/prod/
  approle:
    role_id: <role-id>
    secret_id_file: /run/cma-server/extension-files/secret-id
```

The file name matches the key, so a different key name means a different last path segment. The `kubernetes` login method is no alternative here, because it doesn't work with the chart.